The outreach-composer skill in Anthropic's Small Business plugin forbids selling in the first message to a customer who has gone quiet. Its reasoning is that such a customer often went quiet for a reason, and a pitch confirms they were right to. The message should ask what happened, and mean it. If the customer answers with a complaint, the skill stops the sequence and hands the matter to one of two other skills, `review-reputation` or `ticket-deflector`. It warns that continuing to sell over a complaint is how a quiet customer becomes a public review.